Two co-founders are debating a purchase. The one who doesn't write code suspects that an AI coding tool would speed up only the engineers and leave her filing requests for small interface tweaks. Parahelp's experience, as told by its co-founder Mads Lunau Liechti in "The Claude Code guide for startups" (August 20, 2026), points to gains for both groups.

"Not only were engineers shipping much more, but non-technical people (like me) were also suddenly shipping UI changes and other product improvements," he said. UI changes are changes to the user interface, the kind of tweak she currently requests from others. The guide gives the reason under its "Everyone ships" principle: with Claude Code, a person can create functional features without fluency in a coding language. Liechti's statement describes Parahelp specifically, and he counts himself among the non-technical people who shipped.